Priya maintains a TypeScript billing library, and each time she asks for new tests she wants them to look like the ones her team already writes. The skills reference in the claude-automation-recommender skill, part of the claude-code-setup plugin in anthropics/claude-plugins-official, gives an example for this need: a custom skill called `gen-test`. A skill is packaged expertise stored in a `SKILL.md` file, and this one generates tests for a file following project conventions. It keeps sample tests beside its instructions:

```
.claude/skills/gen-test/
├── SKILL.md
└── examples/
    ├── unit-test.ts
    └── integration-test.ts
```

`SKILL.md` links to both files as the expected patterns:

```
- Unit tests: [examples/unit-test.ts](examples/unit-test.ts)
- Integration tests: [examples/integration-test.ts](examples/integration-test.ts)
```

The frontmatter sets `disable-model-invocation: true`, so Priya starts the skill herself with `/gen-test` and Claude cannot invoke it on its own.